`customHeadersHelper` is a Claude Code setting in the authentication and providers group. It generates rotating HTTP headers for a gateway by means of a command you supply. Its scope is narrower than that of many keys: it can go only in user settings at `~/.claude/settings.json` or in the managed settings your organization deploys. Project settings (`.claude/settings.json`) and local settings (`.claude/settings.local.json`) are outside its scope.